Code written for the npm build of the Zoom Video SDK for Web gets `ZoomVideo` by importing it from `@zoom/videosdk`. Loading the CDN script instead provides no export called `ZoomVideo`, so one extra line is required before calls such as `ZoomVideo.createClient()`:

```javascript
const ZoomVideo = WebVideoSDK.default;
```

The line is needed because the CDN build's export is named `WebVideoSDK`, a difference flagged by the `video-sdk/web` skill in the Zoom plugin for Claude.